**`managed-agents/self-hosted-sandboxes/openshell`**

`managed-agents/self-hosted-sandboxes/openshell` is the path, within the `anthropics/claude-quickstarts` repository on GitHub, of the NVIDIA OpenShell sandbox example. It is built on a spawn script, a script that launches one sandbox per claimed work item. Anthropic offers it as the example of keeping a self-hosted Claude Managed Agents (beta) sandbox from sending data out through `api.anthropic.com`, which code in a sandbox can otherwise call with a Developer API key of its own.